**Frequently asked questions: OpenTelemetry and the Anthropic PHP SDK**

*Does it matter when tracing is set up?*

Yes. OpenTelemetry records each unit of work as a span, and a tracer provider is the object that creates spans and passes them on for export. Tracing the Anthropic PHP SDK depends on having one, and it has to be registered ahead of the earliest Claude API call that you want to appear in a trace.

*One of our clients should stay out of the traces. Is there a switch for that?*

Pass `false` as the `openTelemetry` named argument when you construct that client. The setting disables spans for that instance alone:

```php
use Anthropic\Client;

$quietClient = new Client(openTelemetry: false);
```

*Where does a conversation ID go?*

To give one call a conversation ID, put it in that call's request options. The value sits under the `openTelemetry` key, in a field named `conversationId`:

```php
$message = $client->messages->create(
    maxTokens: 1024,
    messages: [['role' => 'user', 'content' => 'Hello, Claude']],
    model: 'claude-opus-5-6',
    requestOptions: ['openTelemetry' => ['conversationId' => 'conv_42']],
);
```

*Part of our PHP code reaches the Claude API through raw HTTP. Can its API spans still join our trace?*

They can. Code that uses raw HTTP or some client other than the Anthropic SDK writes the trace context of the active span, the data that identifies the current trace, into the outgoing request headers:

```php
use OpenTelemetry\API\Trace\Propagation\TraceContextPropagator;

TraceContextPropagator::getInstance()->inject($headers);
```

Send the request with `$headers` after that line has run.